Permission prompts in Claude Code can be sent somewhere else for review. One pattern from the Claude Code team forwards them to Opus, which is set up to scan each request for attacks and automatically approve those that are safe. Slack and WhatsApp are other destinations for the prompts. The routing is done with a hook, meaning logic that runs deterministically at a lifecycle event, and the event to use is `PermissionRequest`.